**Q: What has to be true on the runner side once Claude Code self-hosted runners use the Agent Proxy?**

Each runner behind the self-hosted Agent Proxy (public beta) needs four things. It has the proxy's address, it trusts the proxy's certificate authorities (CAs), it runs as a non-root user, and it reaches only what the runner egress rule allows, which is the proxy apart from that rule's exceptions.

Review identities as well. Any identity that sessions can use must have none of the rights ruled out for protecting the Agent Proxy VM and its disk. That includes the runners' cloud identity and their Kubernetes service account. The proxy's disk holds its keys and any stored secrets, so those rights need checking before you call the setup finished.